# Choosing the key for a job that moves Claude Enterprise members to `managed`

Suppose an operations team wants support staff in a Claude Enterprise organization to get their permissions from groups, and it needs an Enterprise Admin API key for the automation. Four questions settle the choice.

**Which role is the target?** Each member has a single organization role out of five: `user` (standard member), `managed` (permissions granted by the custom roles on the member's groups), `owner` (an organization owner), `membership_admin` (manages the organization's members) and `primary_owner` (held by exactly one person). The Admin API can hand out only the first two, whether in a new invite or in a role update, so `managed` is within reach.

**Which scopes does that take?** Setting `user` needs `write:members`. Setting `managed` needs `write:members` and `write:rbac_groups` together, since the role ties a person's permissions to the custom roles attached to their groups. No scope helps if the identity provider manages roles through advanced SSO or advanced SCIM provisioning; role updates then return 400.

**How far must the key reach?** The `rbac` in these scope names and paths stands for role-based access control, in which groups connect members to custom roles. A group belongs to the parent organization and all organizations beneath it. A key for one organization may carry `read:rbac_groups` and `write:rbac_groups` and will reach the groups available to that organization. Reaching every group takes a key that works across all organizations.

**How is the key supplied?** Put it in the `ANTHROPIC_API_KEY` environment variable. The SDK and the `ant` CLI pick it up and add the `anthropic-version` header too. That header is required on each request, so a cURL script must send it itself alongside `x-api-key`.